**Worked example: preparing file logs on three setups**

A team wants to be able to answer a debugging question later: when a stored file goes missing, what happened to it? The team uses the Files API in three ways and prepares each one before launch.

**Setup A: Developer API keys and the Claude Console.** The team turns on the organization's Compliance API, whose Activity Feed records file uploads, content downloads and deletions. Timing matters here. Nothing is logged while the Compliance API is off, and those gaps can never be filled in afterward. The team also notes that list calls and metadata lookups are absent from the feed by design.

**Setup B: Claude Platform on AWS.** Files API requests are audited through the cloud provider, so the team enables AWS CloudTrail data events.

**Setup C: Claude Models on Google Cloud (Anthropic managed).** The team enables Data Access logs in Cloud Audit Logs. Because these logs can miss Claude Console actions, the Compliance API and its Activity Feed cover those.

A month later, a Messages request under Setup A fails before inference, and the feed shows no `platform_file_deleted` entry for the file it referenced. An engineer sends `GET /v1/files/{file_id}` without a beta header and sees an `expires_at` timestamp three days in the past. The file had expired, and its metadata was still readable because it stays available for up to 30 days after expiry. The upload had included `expires_in_seconds`, a setting made once at upload and not changeable, so the team uploads the document again with a longer lifetime, within the 7,776,000-second (90-day) maximum.